**Q: Our GitHub tokens get replaced on a schedule. Is that going to be a problem for a coding agent on Claude Managed Agents?**

Token rotation is supported. Claude Managed Agents has a resource named `github_repository`, and rotating the token is one of the things it provides for.

The same resource supports mounting multiple repositories, which helps if the agent's work later extends past a single repo, for example to a service and a shared library. For the exact shape of `github_repository`, the steps for multi-repo mounting and the rotation procedure, use the GitHub page of the Managed Agents docs on platform.claude.com. Match your scheduled job to the procedure given there.